**Some of our tunnel creation events have a token ID and others don't. What decides that?**

It depends on whether the token was issued together with the tunnel. Anthropic's Compliance API records a `tunnel_created` activity at `GET /v1/compliance/activities` whenever an MCP (Model Context Protocol) tunnel is created, and it identifies the tunnel by `tunnel_id`.

The `tunnel_token_id` field is optional and nullable. It holds the id of the tunnel token that was issued with the tunnel and returned once in the create response. You will see it only when creating the tunnel also issued its token. For a tunnel whose token is revealed separately, `tunnel_token_id` is absent from the `tunnel_created` record, and that absence is expected.